**Passing the AWS session token when updating a telemetry destination**

Three AWS credential values appear in the curl request that updates a telemetry destination, an OpenTelemetry export endpoint, on Claude Platform on AWS. The access key ID and the secret access key travel together in curl's `--user` option. The session token travels separately, as an HTTP header on the request to this beta operation. That header is named `x-amz-security-token`:

```bash
--user "$AWS_ACCESS_KEY_ID:$AWS_SECRET_ACCESS_KEY" \
-H "x-amz-security-token: $AWS_SESSION_TOKEN"
```